Imminent physical harm or death is the kind of danger that can lead Anthropic to give a government information about a customer or end user with no subpoena, warrant or other valid legal process behind the request. A belief that such an emergency exists is not enough alone: handing over the information without delay must also be something that may avert the emergency. This pair of conditions makes up the emergency exception to Anthropic's rule that government requests must follow valid legal process.